Only one case escapes the "not eligible" status that Claude Managed Agents, a beta product, has for zero data retention. The case has two conditions that go together: the Managed Agents deployment is self-hosted, and it is under Legacy ZDR. Without both, Managed Agents and its agent toolset (the built-in tools that Claude uses in a session) do not qualify for zero data retention, abbreviated ZDR.